An aquarium-maintenance company wants to predict which of its agent's script requests to Claude will be turned away, without running each one and waiting.

For Claude Managed Agents (beta), two questions decide whether the Claude API rejects a call from a cloud sandbox with `limited` networking:

1. What does the call do?
2. Which Claude organization owns its API key?

The owner is either the session's organization, meaning the one that runs the session with all of its workspaces, or another organization. Some calls fail with a key from any organization, and others fail when another organization owns the key. Deleting a memory store fails either way. Reading a session is not affected with a key from the session's organization but fails with another organization's key.

The developer records both answers for each call, then moves the affected ones out of the sandbox before December 14, 2026.